**A weekly summary with room for questions**

An operations director at a construction supply company receives a static summary every Friday. When a fuel figure looks high, he emails three people and waits for an explanation.

The Samsara MCP plugin, which connects Claude to a Samsara account, offers another route. Its listing in the Claude marketplace says users can get weekly reports covering five areas: safety, compliance, dispatch, maintenance and fuel. After reading a report, the user can ask Claude follow-up questions on any number in it.

The director would ask Claude for the weekly report, then ask about the fuel figure in the same place. Building a weekly report is one of the multi-step tasks that the listing says Claude works through, running the queries available for the account against live Samsara data.